**Tone, intent and context without the review delay**

Whether a comment is acceptable often depends on its tone, its intent and its context. Bag-of-words models and simple pattern matching, both traditional machine learning techniques, frequently struggle to pick up those signals. People read them well, yet a human review takes time. For an application that wants meaning understood and verdicts returned fast, Claude addresses the two needs together as a content moderator.